**What does the main conversation see when a subagent works?**

*I'm fairly new to subagents in Claude Code. When Claude hands off a task, does everything the helper does end up in my main conversation? And what stops it from going on forever?*

Only the final result comes back. Claude Code's Agent tool spawns the subagent in a separate context window, where it works through its task autonomously. When it finishes, it returns its result to the parent conversation. The parent doesn't see the tool calls the subagent made along the way or their outputs, so a file the subagent read is known to the parent only through what that result says.

To cap how long it works, set `maxTurns` in the subagent definition, which limits how many turns the subagent runs.